**Starting a new task cleanly in Claude Code**

Suppose a login redirect bug is fixed and a database migration comes next. The old debugging history would otherwise be resent on every turn, adding cost and filling context. Dropping that history at a task switch does more for quality and cost than any other step, and it leaves `CLAUDE.md` and the project files in place. The command is:

```
/clear
```

There is no way to reverse it, so save anything useful beforehand or choose `/compact` to retain a recap.